**Changing a Claude Tag setting for the whole organization**

Code that uses the Claude Tag API (beta, Claude Enterprise only) can update a Slack channel or a Slack workspace, but the level above the workspace is out of its reach. A change there is made by an organization owner in claude.ai, for the most part on the **Slack** page within the Claude Tag settings. This broadest level is known as the organization's Slack defaults.